**Q: What should my backend do when a customer removes my app from their Zoom account? I haven't built anything for that yet.**

Handle the `app_deauthorized` webhook event. The Marketplace Publishing & ISV Guide in the partner-built Zoom plugin for Claude (`anthropics/knowledge-work-plugins`) shows what to do when a customer uninstalls a Zoom Marketplace app:

```javascript
if (event === 'app_deauthorized') {
  const accountId = payload.account_id;
  
  // Clean up customer data
  await db.query('DELETE FROM zoom_installations WHERE account_id = $1', [accountId]);
  
  // Optional: Delete customer data per compliance requirements
  await cleanupCustomerData(accountId);
}
```

The handler takes the account ID from `payload.account_id` and deletes that account's row from `zoom_installations`, the table holding each customer's OAuth tokens and settings. Deleting the customer's other data is marked optional, to be done per compliance requirements. The handler then returns HTTP 200.